# One inspector core for Web, CLI, and TUI

A single core shared by Web, CLI, and TUI is part of the new web-based inspector for the Model Context Protocol (MCP). The working group focused on that inspector can be found on Discord in `#inspector-v2-wg` and has three leads, namely Cliff Hall, Ola Hungerford, and Bob Dickinson. MCP names this group Inspector V2.